**VS Code additions in Claude Code 2.1.70**

Claude Code 2.1.70, a release of Anthropic's agentic coding tool, brought three features to VS Code. A spark icon in the activity bar lists all Claude Code sessions, and those sessions open as full editors. Plans gained a full markdown document view, with support for adding comments to provide feedback. The third addition was a native MCP server management dialog, opened by typing `/mcp` in the chat panel, which enables or disables servers, reconnects them and manages OAuth authentication without a switch to the terminal.